# Runbook: supervising a long codebase audit with Claude subagents

Use this when operating Anthropic's Python SDK orchestration mode example (Claude API, `claude-opus-5-6`), which fans an audit out to parallel subagents. Its bash tool has no sandbox and runs with the launching process's permissions.

**Before starting.** Look for a file at `JOURNAL_PATH`. This journal is a local JSON map from the SHA-256 of each subagent prompt to its result, checked ahead of every dispatch so that dozens of subagents needn't be paid for twice. Remove it for a fresh audit, because entries are otherwise served indefinitely.

**If the network drops.** Wait. Each subagent call carries `timeout=REQUEST_TIMEOUT_SECONDS`, set to 600, so the damage is confined to the affected subagent and the others carry on.

**If you must stop the process.** Interrupt it and launch it again later with the journal in place. Only subtasks that never completed are recomputed.

**If two identical prompts both ran.** That is expected inside a single wave. The journal deduplicates across runs only.

**If a result says "(subagent hit the turn limit before finishing)".** `run_subagent` gives each subtask the bash and `report_findings` tools and up to `MAX_SUBAGENT_TURNS` requests, and this subagent used them all. The message is an ordinary return value, not an exception, so the journal records it like any other result. Reword the subtask or delete the journal to try again.

**When reading the output.** Every result arrives at the orchestrating agent with a verdict from a second wave, which starts after the first finishes. Verifiers use the same subagent path, rebuild the claims from the material under audit, and try to refute them. They are told to choose refuted when unsure, so read the stated reason before discarding a finding.